**Telling the Claude Code GitHub Action which cloud to use**

To point the Claude Code GitHub Action at a cloud provider, add one input under `with:` in the workflow's `anthropics/claude-code-action` step. Google Cloud's Agent Platform is selected by an input whose name differs from the product's name, `use_vertex`:

```yaml
with:
  use_vertex: "true"
```

Workflows that should run on Amazon Bedrock set `use_bedrock: "true"` in the same place, and those meant for Microsoft Foundry set `use_foundry: "true"`.